**Tunnel OAuth configuration** separates the browser's hostname from Claude's when an MCP tunnel connector in Claude Enterprise signs members in with OAuth. **Authorization endpoint** is the `https://` sign-in URL that browsers open, such as `https://sso.example.corp/authorize`. It is public or on the corporate network, and it can't be under `tunnel.anthropic.com`. **Token endpoint** is normally on the tunnel hostname of the route to the authorization server, such as `https://auth.abc123.tunnel.anthropic.com/oauth/token`. For each endpoint, take the path from the authorization server's metadata without changing it.